**Q: Our service falls back to an older Claude 4.5 model when needed, reusing the same request body with `thinking: {"type": "adaptive"}`. The fallback always fails with a 400. Why?**

Claude 4.5 and earlier models support only extended thinking, so the adaptive setting from your main request isn't valid there. The Claude API rejects it with an `invalid_request_error` that reads:

```text
adaptive thinking is not supported on this model
```

Give the fallback its own thinking configuration. On Claude 4.5 and earlier models, send `thinking: {"type": "enabled", "budget_tokens": N}`, replacing `N` with your token budget. Keep that form away from Claude 4.7 and later models, which reject `"enabled"` with a 400 error of their own.